Extra care in cross-matter settings is prompted when a matter is marked heightened, one of three confidentiality levels alongside standard and clean-team. A matter is also classified by type, and the seven typical categories are financing, board matter, entity reorg, integration project, M&A buy-side, M&A sell-side and other. Both choices are made during the new-matter intake of the `matter-workspace` skill in claude-for-legal's corporate-legal plugin.